**`requestTimeout` for a slow LSP server in a Claude Code plugin**

`requestTimeout` is a field on a language server entry in a Claude Code plugin, set in `.lsp.json` or under the `lspServers` manifest key. Without it, requests to the server time out after `60000` milliseconds. For a server that starts slowly, set it higher than the time the server takes to answer the initialize request, and leave `startupTimeout` out of the same entry. This entry uses `120000` as an example value:

```json
{
  "gopls": {
    "command": "gopls",
    "args": ["serve"],
    "extensionToLanguage": {
      ".go": "go"
    },
    "requestTimeout": 120000
  }
}
```